`ant apply`, a command of Anthropic's ant CLI since version 1.30.0, works in three steps. First, a developer describes resources in files in their repository: agents, environments, skills, memory stores, and deployments. Second, the developer runs the command. Third, the command prints a plan, and the developer approves it.

```
ant apply
```